**Worked example: logging a failed database connection over MCP**

An MCP (Model Context Protocol) server cannot reach its database on `localhost`, port 5432, and wants to tell the client. Protocol version 2026-07-28 offers the `notifications/message` notification for this. The feature is deprecated as of that same version (SEP-2577). It is kept in the specification for at least twelve months and is covered by the deprecated features registry.

**Precondition.** The client has opted in to logs by putting `"io.modelcontextprotocol/logLevel"` in a request's `_meta`.

**Step 1: severity.** The params follow `LoggingMessageNotificationParams`, where `level` is a required `LoggingLevel`. The server uses `"error"`.

**Step 2: origin.** The optional `logger` string names the logger that issued the message. Here it is `"database"`.

**Step 3: payload.** `data` is required and typed `unknown`, which means any JSON serializable value is allowed. The plain string `"Connection failed"` would be valid. An object lets the server include the host and port as separate values, so this example uses one. The optional `_meta` is left out.

**Result:**

```json
{
  "jsonrpc": "2.0",
  "method": "notifications/message",
  "params": {
    "level": "error",
    "logger": "database",
    "data": {
      "error": "Connection failed",
      "details": {
        "host": "localhost",
        "port": 5432
      }
    }
  }
}
```

The keys `error` and `details` belong to this server's payload and are not fields of the params type. A client reading `data` should check its type first, because the next log message may hold a string.